**Pin the effort or raise it per request?**

*I'm writing two features on Claude Opus 5.5 in Swift. One should always think hard, the other only occasionally. Which knob suits each?*

Claude for Foundation Models (beta, OS 27 betas) has one for each. For the always-hard feature, set `fixedEffort:` so every request runs at the same effort level:

```swift
ClaudeLanguageModel(name: .opus5_5, auth: auth, fixedEffort: .xhigh)
```

For the occasional one, leave `fixedEffort:` unset and pass a reasoning level on the individual request. Apple's named levels top out at high, so going further takes a custom level that names the Claude effort, `.custom("xhigh")` or `.custom("max")`.

A pinned `fixedEffort:` overrides the framework's per-request hints. Whichever level you pick must be accepted by the model.